**Q: curl auth flags for getting a vault credential on Claude Platform on AWS?**

Sign the request with AWS SigV4 and pass your workspace ID in a header. This is the full command for the beta Retrieve a Credential endpoint:

```bash
curl https://aws-external-anthropic.$AWS_REGION.api.aws/v1/vaults/$VAULT_ID/credentials/$CREDENTIAL_ID \
    -H 'anthropic-version: 2026-10-21' \
    -H 'anthropic-beta: managed-agents-2026-04-01' \
    --aws-sigv4 "aws:amz:$AWS_REGION:aws-external-anthropic" \
    --user "$AWS_ACCESS_KEY_ID:$AWS_SECRET_ACCESS_KEY" \
    -H "x-amz-security-token: $AWS_SESSION_TOKEN" \
    -H "anthropic-workspace-id: $ANTHROPIC_AWS_WORKSPACE_ID"
```

The `--aws-sigv4` flag names the region and `aws-external-anthropic`. The `--user` flag supplies the AWS access key ID and secret access key, joined by a colon. The session token goes in `x-amz-security-token`, and `anthropic-workspace-id` carries the workspace ID. This command uses no Anthropic API key.